Setting a gym reminder for next Wednesday can require knowing today's date, moving forward to Wednesday, and creating the reminder. In Claude Academy's example of a Claude API agent, Claude might do this by running `get_current_datetime`, `add_duration_to_datetime` and `set_reminder` in sequence. Lighter questions use shorter chains: the weekday 11 days from now needs only the first two of those tools, in that order, and the current time needs just `get_current_datetime`.